# Briefing: Status of the Tunnels API on the Claude Platform

Anthropic's Tunnels API, served under the path `/v1/tunnels`, is in research preview on the Claude platform. Two conditions come with that status. Requests must carry a beta header, and the API may change without a deprecation period.

The required header is:

```
anthropic-beta: mcp-tunnels-2026-06-22
```

**What it replaces.** The Tunnels API supersedes the Admin API endpoints at `/v1/organizations/tunnels`. Those older endpoints remain available during a migration window, so both paths exist for that period, and `/v1/tunnels` is the successor.

**What it contains.** The Tunnels API reference documents ten endpoints in two groups. Six of them act on tunnels: create, get, list, archive, reveal token and rotate token. The other four act on tunnel certificates: create, get, list and archive. The research preview status and the `anthropic-beta: mcp-tunnels-2026-06-22` requirement apply to all ten, with no exception for read requests.

**Where it starts.** The base path serves two operations, distinguished by HTTP method. A POST creates a tunnel, and a GET lists tunnels. The method, path and beta header for each are:

```
POST /v1/tunnels
anthropic-beta: mcp-tunnels-2026-06-22
```

```
GET /v1/tunnels
anthropic-beta: mcp-tunnels-2026-06-22
```

The remaining eight endpoints sit below that base path and include a `{tunnel_id}` segment, a placeholder that stands for one tunnel's identifier.